A catering company's menu-costing agent writes a small script that asks Claude to tidy up ingredient names. The developer gave the script an API key from the company's events division, which has its own Claude organization. The run stops with HTTP 403 and this text:

```text
Access restricted by network policy. Contact IT Administrator.
```

The key hasn't expired, and `api.anthropic.com` is in the sandbox's allowed hosts. The rejection comes from the Claude API restrictions in Claude Managed Agents (beta). The script runs in a cloud sandbox with `limited` networking and calls the Messages API with a key owned by an organization other than the one running the session. The company's second organization counts as another organization. The remedy is to move this Messages API call out of the sandbox.